**My understanding is that OffDeal's buyer search agent just runs one quick lookup in a few minutes. Correct?**

That understates it. OffDeal, an AI-native investment bank, built a buyer sourcing skill (a self-contained set of instructions for its agent) that encodes how experienced bankers find acquirers. With it, a long-running agent on the Claude Agent SDK works autonomously for up to 4 hours. During that time it researches potential acquirers across 10 different sourcing methods, cross-references its findings and recursively refines its search. Anthropic's case study says this gives a level of depth and individual vetting that would be difficult to sustain manually across hundreds of candidates.